**Prefill latency**

Prefill latency is the time spent processing the context before a model responds, and it scales with context length. For an agent running on the Claude API, every turn pays to process the full context, however much of it is still useful. The Claude Cookbook's context engineering guide (March 20, 2026) noted this for its baseline research agent, which had no context management and carried hundreds of thousands of tokens of file content, most of it already processed and noted.